**Q: How do I turn on MCP events in Claude Code? Version, flag?**

Use Claude Code v2.1.345 or later, and start it in a local terminal with this environment variable set:

```
CLAUDE_CODE_EXPERIMENTAL_MCP_EVENTS=1
```

This opts you in to the MCP events beta announced on December 15, 2026, which is offered on the Pro, Max and Ultra plans. With the beta, Claude Code can subscribe to events from Model Context Protocol (MCP) servers that offer them, and Claude can act when one arrives, for instance when a build finishes. Anthropic notes that the beta may change as it learns from feedback.